Gmail, Slack and PagerDuty do not share one consistency model, and neither do the other systems that an MCP server may wrap. Any single guarantee imposed on all of them would fail in one of two ways: a weak one would help nobody, and a strong one could not be built on such varied backends. For that reason, stronger guarantees are left to the individual servers that need them. This is the position of the Model Context Protocol Events extension, SEP-3415 (created 2026-10-05), which sets no protocol-wide consistency model for events.